**Q: Half the "failures" in my Claude API eval are right answers wrapped in code fences or capitalised differently. Do I need to abandon string matching?**

Not necessarily; the matcher is just too rigid. Exact-match and substring graders reject correct answers over surface differences, and there are two fixes. One is to normalise both sides, the model output and the expected answer, before comparing. The other is to accept a small set of equivalent forms for each case. Fences and casing are two of the usual culprits. Look also for whitespace, `4` versus `4.0`, thousands separators, units, and a sentence wrapped around the answer. With an expected value of `4`, for instance, "The answer is 4.0" should count as a match.